Choosing the 2-minute quick start does not lock a law school clinic into its default settings. When the supervising attorney later wants to complete the entire interview, the command is `/legal-clinic:cold-start-interview --full`, available anytime. When only one part needs another pass, the command is `/legal-clinic:cold-start-interview --redo <section>`. Claude mentions both at the close of the quick path in the cold-start-interview skill of the legal-clinic plugin, which Anthropic publishes in its claude-for-legal repository.